The `messages create` subcommand of the `ant` CLI sends a request to the Messages API, part of the Claude API. It assumes that the binary is installed and authenticated. In this call, `--model` is `claude-opus-5-6`, `--max-tokens` is `1024`, and `--message` carries one user message with a `role` and a `content` value:

```bash
ant messages create \
  --model claude-opus-5-6 \
  --max-tokens 1024 \
  --message '{role: user, content: "Hello, Claude"}'
```